**Splitting by Slack person and by team in one call**

Sofia is building a report for a marketing agency and hopes a single request can show which Slack member used Claude and which team to charge. The legacy Claude Enterprise per-user cost report, `GET /v1/organizations/analytics/user_cost_report`, does not allow that pairing.

Grouping by `claude_tag_user_id`, the Slack user ID that Claude Tag (Claude in Slack) usage is attributed to, cannot be combined with `group_by[]=rbac_group_id` or with the `rbac_group_ids[]` filter. An RBAC group is the team that usage is attributed to. Sofia sends two requests with her `read:analytics` key: the one below for Slack members, and another with `group_by[]=rbac_group_id` for teams.

```bash
curl -G https://api.anthropic.com/v1/organizations/analytics/user_cost_report \
    -H 'anthropic-version: 2026-10-21' \
    -H "Authorization: Bearer $ANTHROPIC_API_KEY" \
    -d 'starting_at=2026-09-01T00:00:00Z' \
    -d 'group_by[]=claude_tag_user_id'
```

The endpoint for new integrations is `GET /v1/organizations/analytics/cost`.